Suppose you scanned a repository in Claude Code, kept committing, and now want fixes for the earlier findings. New commits alone don't force you to scan again. What matters is whether your current history still contains the scanned commit: if it does, you can patch from the existing report, and if it doesn't, accept the new scan that is offered. That is how the Claude Security plugin handles patching from an older report.